**Q: I mostly use Claude Code inside VS Code and sometimes in Claude Desktop, almost never in the terminal. I figured the January 2027 advisor shutoff was only a command-line thing. Am I right?**

No, the shutoff reaches beyond the terminal. Anthropic's announcement of December 21, 2026 names three places where Claude Code's experimental advisor feature turns off starting January 5, 2027: the Claude Code CLI, Claude Desktop, and VS Code. The advisor is the feature that supplies a second model's input on a task. The condition is how Claude Code is accessed: the shutoff applies when it is used through Anthropic's own API and apps. Claude Enterprise in AWS Marketplace is excepted. So someone using Claude Code in VS Code or Claude Desktop through Anthropic's own API and apps is affected just as a CLI user is.